An editor at a publishing house wants feedback on a manuscript full of margin remarks, footnotes and pending revisions. She has been pasting those pieces into a chat one at a time because she assumes an assistant sees only the body text.

Claude for Word makes the pasting unnecessary. The add-in reads the content of the currently open document, including text, comments, tracked changes, footnotes, tables, and bookmarks. She can open the manuscript and ask, for example, "Work through my open comments."

The reach has a boundary: Claude only accesses the document she has open in Word, so another manuscript that sits closed is not read. The breadth also means that remarks in comments and tracked changes are visible to Claude along with the main text. For highly sensitive or regulated data, users should follow their organization's data handling policies.